An auction house tells Claude, across its whole Slack workspace, to quote lot numbers in every answer. The jewelry team then gives its channel separate directions about gemstone terms and is surprised that lot numbers keep appearing. That is how instructions work in Claude Tag, the settings that govern Claude in Slack. Other workspace settings reach only the channels that don't set their own value, but a channel's instructions are added to the workspace's, so both sets apply.

If the team later wants only the house-wide text, a developer clears the channel's part through the Claude Tag API, a beta for Claude Enterprise organizations. In Python:

```python
client = anthropic.Anthropic()

channel = client.beta.organization.claude_tag.slack_channels.update(
    "slch_011CZkZmRt4vNq8sHbYw2KdX",
    settings={"instructions": None},
)

print(channel.settings.instructions)
```

The response carries no instructions, and the inherited ones are all that apply in the channel.